**Making one plugin mandatory and another disappear**

Fatima leads developer experience at an insurer. She has been emailing reminders to keep the team formatter plugin on and an old linter plugin off. In Claude Code, `enabledPlugins` replaces the emails. Anyone can set it in any settings scope, and managed settings lock it:

```json
{
  "enabledPlugins": {
    "code-formatter@your-marketplace": true,
    "old-linter@your-marketplace": false
  }
}
```

As a managed policy key, `true` force-enables the plugin, while `false` blocks it at every scope and hides it. The key doesn't install a plugin whose marketplace (the catalog it comes from) isn't registered or allowed, so Fatima also registers it with `extraKnownMarketplaces` and, if a `strictKnownMarketplaces` allowlist is set, allows its source.